Two developers at a board-game publisher disagree over which ID from a decoded Azure token should admit their rulebook translator to Claude. One wants the object ID and the other wants the client ID.

In Workload Identity Federation with Microsoft Entra ID, both claims appear in a v2.0 token, and an Anthropic federation rule uses them for different scopes. Matching `oid`, the managed identity's object ID (identical to `sub`), authorizes one specific managed identity to obtain Claude API access, and it is the default. Matching `azp`, the calling identity's client ID, authorizes every workload that shares one app registration.

The translator runs under a managed identity, so the choice changes nothing in practice: a managed identity's `azp` is unique to it and therefore equivalent to `oid`. The pair keep the default `oid` match. In v1.0 tokens the claim names and values differ.